The Meeting SDK Web 5-Minute Preflight Runbook in the partner-built Zoom plugin for Claude is arranged as eight numbered parts. The first five are confirmations: integration surface, required credentials, lifecycle order, event/state handling, and cleanup plus upgrade posture. Part six is a set of quick probes, and part seven is a fast decision tree that maps symptoms to likely causes. Part eight, Source Checkpoints, closes the runbook with links to official Zoom docs and paths to raw docs in the repository.